Priyanka leads the platform team at a logistics company, and a colleague has proposed wiring a GitHub automation into the pipeline that gates every release. Before she agrees, she wants to know whether the behavior it depends on will still work the same way next quarter.

The automation is Claude Code Action, from the GitHub repository anthropics/claude-code-action. Its page on experimental features, docs/experimental.md, opens with a note: "Experimental features are considered unstable and not supported for production use. They may change or be removed at any time."

For Priyanka, that note has two consequences. Anything the project classes as experimental carries no support in a production setting, and it can be altered or taken out whenever the project decides. A release gate is a production use, so an experimental feature is not a supported foundation for it.